A Python tool writes subtitles for cooking videos. Nearly all of its calls belong to one workspace, but an occasional test call stands alone, and the developer's key is scoped to the organization, so each Claude API request must name a workspace.

The Claude Python SDK sets the `anthropic-workspace-id` header at two levels. Passing `extra_headers` to `client.messages.create(...)` covers a single request, which suits the test call. Passing `default_headers` to `Anthropic(...)` covers every request from that client, which suits the main pipeline.

```python
client = Anthropic()
message = client.messages.create(
    model="claude-opus-5-6",
    max_tokens=1024,
    messages=[{"role": "user", "content": "Hello, Claude"}],
    extra_headers={"anthropic-workspace-id": "wrkspc_01AbCdEfGhJkLmNpQrStUvWx"},
)

workspace_client = Anthropic(
    default_headers={"anthropic-workspace-id": "wrkspc_01AbCdEfGhJkLmNpQrStUvWx"},
)
```

With a Developer API key scoped to one workspace, the header can be omitted.